`access_denied` returned by your sign-in request to `auth.claude.com` doesn't end the connection attempt in connector sign-up with Claude, a Claude Platform beta. Your server keeps Claude's request, the saved authorization request asking for access to the person's account, and shows your login page along with a way to cancel. Only when the person cancels do you redirect to Claude's `redirect_uri` with `error=access_denied` and the `state` from Claude's request.